A marketing director has heard that Claude can now send a morning brief and keep working in the background. She opens the Claude app she uses every day, looks for a setting, and asks a colleague where the feature is. What she is looking for is Claude Duet, Anthropic's product in which Claude works as a proactive agent. Claude Duet lives in its own app, separate from the main Claude app. It is available as a standalone app on iOS and Android, and on claude.ai. The two are still linked through her account, since Claude Duet carries over memory, skills, and connected apps from it. As for the future, Anthropic said that what it learns from users will shape how Claude Duet and the main Claude app work together.